# Troubleshooting: A Vendor Key Fails in the Road Trip Planner

In the road trip planner quickstart for Claude Managed Agents, the sandbox holds only an opaque placeholder for each vendor key. The real value, stored as a vault credential, is swapped in at egress when the host and the request location are allowed. When a call to the National Park Service (NPS) or Windy fails, check these points in order.

**Did the request connect at all?** The environment's `networking.allowed_hosts` decides what the sandbox can reach. A host absent from that list never connects.

**Did it connect but carry the placeholder?** The credential has its own `networking.allowed_hosts`, which decides where its secret may be substituted. A host absent from this second list receives the placeholder. The two lists must agree. Add exact hosts, as the quickstart does in both: a wildcard on the credential would let the real key be substituted on a host you did not intend.

**Was the key in the query string?** A credential's `injection_location` has two flags, `header` and `body`, and no query-string option. A key in `?api_key=...` is never substituted, so if the agent falls back to NPS's `?api_key=` form, the request carries the placeholder. APIs that accept only query-parameter auth cannot use environment variable credentials.

**Did you expect setup to reset things?** `./agents/setup.sh` creates the two credentials once. Running it again applies file edits to the vault, environment and both agents, but leaves live credentials alone, so a flipped `injection_location` survives. To rotate a key, update the credential's `secret_value` with `ant beta:vaults:credentials update`, or run `./agents/teardown.sh` and set up again.